**Q: We run the Claude Code gateway in front of several providers. Can Claude Platform on AWS be one of the upstreams, and what happens when an upstream says it doesn't have the requested model?**

Claude Code 2.1.198 addressed both points. It added Claude Platform on AWS as an upstream provider for the gateway, under the identifier `anthropicAws`. In the same release, model-not-found responses began to advance the failover chain, the sequence the gateway moves through when a request can't be served. A response saying that the model wasn't found therefore makes the gateway move on along that chain.